# `CLAUDE_CODE_DISABLE_FEATURE_FLAGS`

`CLAUDE_CODE_DISABLE_FEATURE_FLAGS` is a Claude Code environment variable that version 2.1.319 added on November 6, 2026. Setting it stops Claude Code from fetching feature flags. It does not turn off telemetry. With fetching stopped, every feature flag takes its built-in default value.